**Which data rules cover which subscription?**

A freelance developer pays for Claude Pro himself and runs Claude Code from that account. His client also uses the Anthropic API and has staff on a Team plan. He assumes that one description of data handling covers everything.

Anthropic separates its products into two groups. Claude for Work (the Team and Enterprise plans) and the Anthropic API are commercial products. Claude Free, Pro, Max and Ultra are consumer products, and so is Claude Code when accounts from those plans use it.

His own Claude Code sessions on Pro therefore fall on the consumer side, which is described separately at https://privacy.claude.com/en/collections/10663362-consumers. The client's API use and Team plan accounts fall on the commercial side. He should not apply what he reads about Claude for Work data control to his personal Pro account.